`getMeetingDetails(meetingId)`, in the meeting dashboard example of the Zoom plugin for Claude (`anthropics/knowledge-work-plugins`), looks up one Zoom meeting. It first obtains a token from the example's `getAccessToken()` helper, then sends `GET https://api.zoom.us/v2/meetings/{meetingId}` with the header `Authorization: Bearer <token>`. The route that calls it passes five fields back to its own caller: `id`, `topic`, `start_time`, `join_url` and `host_email`.

```javascript
async function getMeetingDetails(meetingId) {
  const token = await getAccessToken();
  
  const response = await axios.get(
    `https://api.zoom.us/v2/meetings/${meetingId}`,
    { headers: { 'Authorization': `Bearer ${token}` } }
  );
  
  return response.data;
}
```